"Agents and workflows" is the last topic module in the Claude Academy course "Claude on Google Cloud". It covers three kinds of workflow (parallelization, chaining and routing), followed by lessons on agents and tools, environment inspection, and workflows versus agents. Its quiz comes just before the course's Final assessment.